A graduate student in a marine-biology lab wants Claude to label field notes from a notebook script. Her account in the lab's organization has the organization user role, and she assumes that rules out getting a credential of her own.

It doesn't, provided she has the right workspace role. Someone with the organization user role can create a Developer API key in a workspace where they're a Workspace Developer, Workspace Limited Developer, or Workspace Admin. She is a Workspace Developer in the lab's reef-survey workspace, so she follows these steps in the Claude Console:

1. Open the API keys page (`platform.claude.com/keys/api-keys`).
2. Click **Create key**.
3. If the dialog first offers other ways to connect, click **Somewhere else**.
4. Set **Scope** to the reef-survey workspace.

Without one of those three roles in some workspace, she would need to ask an organization admin.